Neither the title of a published Claude artifact nor the gallery-card description entered when publishing it comes through in the Compliance API activity feed at GET `/v1/compliance/activities`. Leaving out the gallery-card text is deliberate. Both fields remain in the schema of the `claude_artifact_published` activity but are not filled anymore: `description` is the omitted gallery-card text, and `title` is marked deprecated.